**Q: Testing my first Zoom OAuth app, I've run into `invalid_client`, `invalid_scope` and `access_denied` at different points. What does each one mean?**

Each has its own cause and fix in the error table of the Zoom plugin's authentication-flows guide, part of Anthropic's knowledge-work-plugins repository. `invalid_client` means the client ID or secret is wrong, so verify your credentials. `invalid_scope` means a scope (a requested permission) is not approved for your app, and the remedy is to check the app's scopes in the Zoom Marketplace. `access_denied` means the user denied permission; the guide's advice is to handle that case gracefully in your UI.